**Windsor.ai for Local Business: What the Plugin Is**

Windsor.ai for Local Business is a plugin in the Claude marketplace. Its purpose is to let someone run the online presence of a local business from Claude, with Windsor.ai as the service in between. It also serves agencies, since it can work across every location that an agency manages.

Google Business Profile is the center of its reporting. According to its marketplace listing, the plugin reports how often a location is viewed on Search and on Maps, and how many calls, direction requests, website clicks and bookings it receives. It also shows which search keywords find each location, together with reviews, ratings and reply rates.

The plugin is made of several kinds of component. One is a connector named Windsor Local Business, which connects to `mcp.windsor.ai`.

A second kind is the skill, and six are included:

- `facebook-organic`
- `google-business-profile`
- `instagram`
- `linkedin-pages`
- `local-business-get-started`
- `local-business-insights`

Four of these are named for a platform. Of the other two, one handles setup and one handles reporting.

An agent called `local-business-analyst` is included as well. It is meant for multi-step work, either on a single local business or on every location of a brand or agency client. The listing's example of such work is diagnosing a drop in calls, direction requests or views.